**Textbook passage: how a name and an ID tie client tool use together in the Claude Messages API**

Client tools run in the developer's code, so the Messages API needs a way to connect what you declare, what the model requests and what you report back. Two strings make that connection.

The first is the tool's `name`. You declare tools in the request's top-level `tools` parameter, where every definition has a `name`, a plain text `description` that explains the tool in detail, and an `input_schema`, which is a JSON Schema object for the expected parameters. Names must satisfy `^[a-zA-Z0-9_-]{1,128}$`. The name `get_weather` passes, while `get weather` and `weather.get` fail, as does anything longer than 128 characters.

Inside `input_schema`, `properties` lists each parameter with its `type` and `description`, `enum` limits the permitted values, and `required` names the parameters that are mandatory. A weather tool can require `location` and offer `unit` with `"enum": ["celsius", "fahrenheit"]` outside `required`.

When a model such as Claude Opus 5.6 calls the tool, the response's `stop_reason` is `tool_use`, and `content` holds one or more `tool_use` blocks:

```json
{
  "type": "tool_use",
  "id": "toolu_01A09q90qw90lq917835lq9",
  "name": "get_weather",
  "input": { "location": "San Francisco, CA" }
}
```

Here `name` selects the function to run, and `input` supplies its arguments. This call has no `unit`, which the schema permits.

The second string is `id`, which is unique to one `tool_use` block. Your answer is a `tool_result` block, sent in a message with role `user`, and its `tool_use_id` repeats that value:

```json
{
  "type": "tool_result",
  "tool_use_id": "toolu_01A09q90qw90lq917835lq9",
  "content": "15 degrees"
}
```

If two blocks in one response both name `get_weather`, their `id` values tell the results apart.